Moving an old spreadsheet of work items into a new tracker, an operations analyst has to show which items belong under bigger ones, when they are scheduled and how long they took. The tracker follows the Canopy build plan (`prompts/canopy/BUILD_PLAN.md` in Anthropic's archived repository anthropics/riv2025-long-horizon-coding-agent-demo), a specification for a JIRA-like app.

Canopy models issue hierarchy with two optional fields, each for different issue types. `epicId` links a Story, Task or Bug to its parent epic. `parentId` links a Sub-task to its parent issue. Scheduling uses a third optional field, `sprintId`, which names the sprint that holds the issue. The hand-arranged order of rows maps to `sortOrder`, a number for manual ordering within board columns or the backlog. The optional `timeEstimate` and `timeSpent` fields are in minutes, so a logged two hours becomes 120.